A global patent corpus of 183 million publications, together with US prosecution data, can be searched and analyzed through one plugin in the Claude marketplace. That plugin is IP Author, and the corpus is IP Author's own. Its listing writes the size as "183M-publication" and summarizes the plugin's purpose as patent search and analysis, while cautioning that results are research support that qualified counsel should review.